Reasoning flowed in one direction only in Claude API tests dated 2026-11-25. Conversations holding `thinking` blocks from Claude Opus 5, Claude Haiku 5.5, Claude Sonnet 5.5, Claude Opus 5.5 or Claude Fable 5.1 kept them when sent to Claude Fable 5.2, as an `input_transformations` value of `[]` confirmed. Sending Claude Fable 5.2's own blocks to any of those five models still gave HTTP 200, but the blocks were left out. The reason attached to each of those drops was `model_binding_mismatch`.